A contractor built an integration for a publishing house that already pulls chat content and file details from its Claude Enterprise organization. The client now asks whether the markings on attached documents, such as Confidential, can show up next to each attachment. The contractor wonders whether upload events are the only place to find them.

They are not the only place. In the Compliance API's beta for Microsoft Purview sensitivity labels, announced on Dec 9, 2026 for eligible Claude Enterprise organizations, the file metadata endpoint and the chat messages endpoint can also return labels for files in chats. This is in addition to the Activity Feed, where a file's upload event can include its label ID.

For Word, Excel, PowerPoint, or PDF files that members uploaded to a chat, the contractor can look for the labels in the responses of those two endpoints.